An agent that makes ten Claude API requests in a tool loop has ten separate hard limits, one per request. Each limit counts thinking and text together and truncates the answer when it is too small; the parameter is `max_tokens`. None of those limits spans the loop. To tell Claude how many tokens the entire loop has, a developer uses a task budget, bearing in mind that it is only a target and enforces no ceiling.